**Which headers a client wrapper should expose**

Amina is writing a thin wrapper around the Claude API for colleagues at a property-management firm, and she has reached the function that uploads a revised skill. She needs to decide which Anthropic-specific headers the function should accept and whether any must be a mandatory argument.

Create Skill Version, the beta Claude API method at `POST /v1/skills/{skill_id}/versions`, lists three headers, and each is optional:

- `anthropic-version`, a string, for example `2026-10-21`
- `anthropic-beta`, an array of AnthropicBeta values
- `anthropic-workspace-id`, a string

Amina can make all three optional arguments, modelling `anthropic-beta` as a list and the other two as plain strings. A typical curl call to `api.anthropic.com` sends `anthropic-version: 2026-10-21` together with `Content-Type: multipart/form-data` and the authentication header `Authorization: Bearer $ANTHROPIC_API_KEY`.